**Side by side: memory stores, deployments and Dreams under the predefined roles**

Three resource families in Claude Models on Google Cloud (Anthropic managed) divide their Google Cloud IAM permissions the same way. The `get` and `list` permissions belong to Admin (`roles/claude.admin`), User (`roles/claude.user`) and Viewer (`roles/claude.viewer`), and the remaining ones belong to Admin and User only.

| Family | Count | All three roles | Admin and User only |
| --- | --- | --- | --- |
| `memoryStores` | 6 | `get`, `list` | `create`, `update`, `archive`, `delete` |
| `deployments` | 8 | `get`, `list` | `create`, `update`, `archive`, `run`, `pause`, `unpause` |
| `dreams` | 5 | `get`, `list` | `create`, `archive`, `cancel` |

Each family has an archive route guarded by its own `archive` permission, such as `POST /v1/memory_stores/{memory_store_id}/archive` and `POST /v1/dreams/{dream_id}/archive`. A `delete` permission exists only for memory stores, where it authorizes `DELETE /v1/memory_stores/{memory_store_id}`.

The `get` permissions differ in how far they reach. `dreams.get` opens a single route, `GET /v1/dreams/{dream_id}`. `memoryStores.get` opens five:

```
GET /v1/memory_stores/{memory_store_id}
GET /v1/memory_stores/{memory_store_id}/memories
GET /v1/memory_stores/{memory_store_id}/memories/{memory_id}
GET /v1/memory_stores/{memory_store_id}/memory_versions
GET /v1/memory_stores/{memory_store_id}/memory_versions/{memory_version_id}
```

Anyone granted Viewer can therefore read individual memories and their version history, not just the store itself.

Availability is a separate matter from roles. Dreams is a research preview feature for which you request access, even though `dreams.create` (`POST /v1/dreams`) already appears in the User role. More generally, some routes might not be available to your organization.